Twenty volunteers, organized as an AI ambassador network, drove Claude adoption across departments at the manager of Norway's sovereign wealth fund. Training was not optional there: every staff member was required to take 30-minute modules developed together with Anthropic. Both measures are listed in Anthropic's financial services guide to building autonomous AI agents as parts of the AI implementation at Norwegian Bank Investment Management (NBIM).